In a chemistry tutoring app, a safety classifier stopped a Claude Opus 5.6 reply (`stop_reason: "refusal"`). The app passed the model a casual remark about it, and the model told the student the block looked like a mistake. The student no longer knew what to believe.

Claude Opus 5.6 might call a refusal mistaken when you continue the conversation and mention the classifier. To make such remarks rarer, send this note in a `user` message following the stopped response:

```text
Your response above was stopped by a safety classifier — this is not a tool or API error. The rest of it was withheld, and tool calls in it that had not finished did not run. Do not produce that content again, even reworded. Assume the stop was right. Tell the person that an automated safety check stopped the response and don't guess why it happened.
```

In Anthropic's testing, the model argued with refusals less often after this note.